**Twelve at a time: how Claude Code queues hooks for one event**

If 20 hooks of the limited kinds fire for a single event in Claude Code, 12 can run simultaneously and the other 8 wait until their turn comes. The cap of 12 is counted per event. It was introduced on October 16, 2026 in Claude Code 2.1.302, and the kinds it covers are prompt hooks and agent hooks.